When the company under evaluation is private, a tear sheet that rests mostly on qualitative material is the expected result and not a shortfall. Business Overview, Strategic Fit and Relationships carry much of the profile in that case, and such a profile is still considered highly valuable. That guidance comes from the formatting notes of the Corporate Development (Corp Dev) template, one of the audience templates in the S&P Global plugin's tear-sheet skill.